A load balancer for a game studio's dialogue-writing tools rebuilds each outgoing Claude API request from a template. It writes its own beta header and its own `thinking` object, replacing whatever the writers' tools supplied. One tool sets an option for handling earlier reasoning on Claude Mythos 5.2, and the option never arrives.

Code that forwards other people's requests should pass two things through exactly as sent: the `anthropic-beta` header and the `thinking.block_binding` field. On models with preserved thinking, including Claude Mythos 5.2, a changed history can make later thinking invalid and fail the API's prefix check. Callers need that field, together with the `thinking-binding-controls-2026-08-01` beta, to choose `"drop_block"`.

The balancer should copy the caller's header and field, with no substitutions. Forwarding only the field is not a workable compromise, because a request carrying the setting without the beta header gets a 400 error.